**Q: Does `ant auth logout --all` merely clear local files? And when would I pick it after an `org:admin` session?**

It goes further than local cleanup. The command revokes the tokens on the server and also removes every `ant` CLI profile and credential.

```bash
ant auth logout --all
```

Use it when you finish admin work on a Claude Console organization and the profile you signed in under is the only one you have. An admin sign-in makes its profile the active one, and with no other profile to activate, `--all` is what keeps it from remaining active.

If you do have another profile, switch back to the one that was active before you signed in, for example with `ant profile activate default`, because `--all` would remove that profile as well.